A web agency uses coding agents that start a preview server and leave it running while a designer reviews the result. After the agency upgrades self-hosted Claude Managed Agents on Kubernetes from 0.15.0 to 0.20.0, previews vanish roughly five minutes after the agent goes quiet.

The idle timeout default changed. In releases after 0.15.0, an idle sandbox ends after about 5 minutes, and its processes end with it. The old default was `30m`.

When agents leave processes running, restore the earlier behavior by setting `sandbox.idleTimeout` to `30m`:

```yaml
sandbox:
  idleTimeout: 30m
```

The value belongs in every sandbox values file, such as `cma-values.yaml`, so an agency with several of those files edits each one. Teams still on 0.15.0 or earlier can make the edit while preparing the upgrade and avoid the symptom.